Claude Duet does its work on its own computer in the cloud, which lets it continue a job after you close the app. For websites that have no connector, meaning no link that you set up between Claude and that service, it uses its own browser, also in the cloud. During the research preview you can't watch it work in that browser or take the browser over. Claude Duet is available by invitation on Pro, Max, and Ultra plans in the US, India, Indonesia, Brazil, and Japan.